Some bedtime stories from a children's reading app seem to end abruptly. The app's Rust backend calls the Claude Messages API with `.max_tokens(1000)` and displays only the text:

```rust
let message = client.messages().create(params).await?;
println!("{}", message.text());
```

To catch unfinished stories, the developer wrote a check for whether the last character is a period. That check guesses from the wording alone and tells him nothing about why Claude stopped writing.

The concept he is missing is the stop reason, meaning the reason that a response came to an end. Stop reasons are one of the core patterns of working with the Messages API, together with system prompts and multi-turn conversations. Claude Platform's "Using the Messages API" guide covers all three, so his next step is to learn stop reasons there before adding more punctuation rules. The other two patterns from that guide will apply when the app gains a storyteller persona and follow-up requests.